**Saving money on routine stretches**

Extra verification tokens billed at a higher per-token price explain why a big model costs more on simple jobs without delivering a better result. When the work is routine and effort (the setting for how much work Claude does) is held equal, either model size usually reaches the correct answer. Switching down to a smaller Claude model in Claude Code therefore cuts spending without hurting quality, as Lydia Hallie explains in "Choosing a Claude model and effort level in Claude Code" (July 7, 2026).